Claude for iOS, the Claude mobile app distributed through Apple's App Store, sometimes needs a manual update before new features appear. If you aren't seeing the latest features, updating the app yourself through the App Store may be what is needed. One exception applies to Claude for Intune, the managed version of Claude for iOS for Enterprise plans: when an organization installed it through Intune, its IT team controls when the app updates.